**Q: I think the comps-analysis skill includes quartiles because an average hides how spread out the peers are. Have I got the reasoning right?**

Yes. The comps-analysis skill in Anthropic's anthropics/financial-services repository says quartiles matter because they show the distribution, not just the average. It adds that a 75th percentile multiple tells you what "premium" companies trade at.

Quartiles are the points that divide ranked values into quarters, and a multiple is a valuation ratio such as EV/EBITDA (enterprise value divided by EBITDA). The skill's statistics block calculates both the upper and lower quartile, shown for its example range:

```
- 75th Percentile: =QUARTILE(B7:B9,3)
- 25th Percentile: =QUARTILE(B7:B9,1)
```

They sit alongside the maximum, median and minimum rows.